**Glossary: terms that come up when porting a harness to Claude Fable 5.2**

**Harness.** The application code around the model that builds requests, runs tools, and stores the conversation.

**Preserved thinking.** A mechanism that Claude Fable 5.2 uses, with a direct consequence for harnesses. If the system prompt, the tools, or a previous message differs from one request to the next, the thinking blocks located after the difference are no longer valid. By default the Messages API then rejects the request.

**Append-only history.** A conversation that grows at the end and is never rewritten. Compaction and context editing are the two exceptions to this practice. Under it, all thinking is retained and the cache hit rate stays high.

**Context editing and compaction.** The two ways to make a Claude Fable 5.2 history shorter without triggering the rejection. Compaction qualifies on one condition: no earlier turns are kept after the summary.

**Displayed token budget.** Prompt text telling the model how many tokens a task may use and how many remain. Its size changes Claude Fable 5.2's spending. Anthropic's coding tests at `high` and `xhigh` effort showed lower cost and equivalent performance once a large budget was removed, which is a reason to try tasks without one.

**Task budgets.** A beta API feature, distinct from a displayed budget. The coding tests just described did not include it.

**"Treat that answer as done" lines.** Two sentences for chat system prompts from the Prompting Claude Opus 5.5 guide. They direct the model to consider a previous answer finished and to aim its thinking at the new message. Tested by Anthropic at `high` effort, they reduced Claude Fable 5.2's thinking on follow-ups and made it far less likely to mention errors in its previous answers.